Will a check for the team `support` also let in a token that says `support-emea`? A developer building a helpdesk triage tool on the Claude API hoped so, because the regional teams share one tool.

It will not. Workload Identity Federation trades an identity provider's JWT for an Anthropic access token according to a federation rule, and the rule's `claims` and `audience` matchers both compare exact strings. In `claims`, each key names a top-level JWT claim and each value is the exact string that the claim must equal. `audience` passes when the JWT `aud` claim contains that exact string. If `aud` is an array, one exactly matching element is enough.

```json
"match": {
  "audience": "triage-tool",
  "claims": { "team": "support-emea" }
}
```

This block accepts `"aud": ["wiki", "triage-tool"]` together with `"team": "support-emea"`, and refuses `"team": "support"`.